The List Federation Rules endpoint of the Claude API (`GET /v1/organizations/federation_rules`) returns an object with two fields. `data` is an array of FederationRule objects. `next_page` is a string or null: an opaque cursor for the next page, or null if there are no more results. The endpoint requires an `org:admin` OAuth access token and does not accept Admin API keys. A shortened response looks like this:

```json
{
  "data": [
    {
      "id": "fdrl_01SDCCSbTxrXDpWc1phhtcfK",
      "name": "prod-deploy-pipeline",
      "type": "federation_rule"
    }
  ],
  "next_page": "next_page"
}
```